Checking the commands that a scan runs is the work of auto mode's classifier, and that classifier depends on one specific model. Pointing the `default_sonnet_model` input at a 5.5 model does not remove the dependency. The model in question is Claude Sonnet 5, which also handles supporting steps when the Claude Security Plugin's GitHub Action runs on a cloud provider, so the account has to serve it.